A systems administrator set up a new compute node with a graphics card for the genomics group. A user reports that their single-cell training job acts as if the card were not there, and he needs to find out why.

When scvi-tools detects no GPU, the scvi-tools troubleshooting guide in Anthropic's bio-research plugin names two causes: CUDA is not installed, or there is a version mismatch. The diagnosis has two sides. From Python, ask PyTorch whether CUDA is available and which PyTorch and CUDA versions it reports:

```python
import torch
print(f"CUDA available: {torch.cuda.is_available()}")
print(f"PyTorch version: {torch.__version__}")
print(f"CUDA version: {torch.version.cuda}")
```

From the shell, check the system's CUDA:

```bash
nvidia-smi
nvcc --version
```

Comparing the two sets of output shows him whether CUDA is missing or the versions disagree.